Before granting Claude API access through Workload Identity Federation (WIF), Anthropic has to verify that a workload's identity token really came from Google. For Google Cloud workloads this check needs no additional setup in Google Cloud, because Anthropic can validate the token itself using standard OpenID Connect (OIDC) discovery. The issuer named in these Google-signed tokens, and the one Anthropic validates against, is `https://accounts.google.com`.